The OpenSEO plugin for Claude lists tools for competitors, domains and businesses on its Claude marketplace page. In the competitor and domain group are `find_serp_competitors`, `get_domain_overview` and `get_domain_keyword_suggestions`. The business group has `get_business_profile`, `get_business_reviews` and `get_business_updates`. OpenSEO is a search engine optimization (SEO) plugin, and competitor research and keyword research are among the tasks its listing says users can do.